**The 24-hour window after last use**

Up to 24 hours, counted from the last use, is how long one part of a Claude structured outputs request can stay cached. That part is the JSON schema, which is held as an optimization, while prompts and Claude's outputs are processed under zero data retention (ZDR). The window covers schemas sent with `output_config.format`. It also reaches tools marked `strict: true`, since strict tool use shares the grammar pipeline.